MCP server counts of 0 in Claude for Excel, PowerPoint, Word, and Outlook telemetry do not prove that no server is connected. On a third-party platform connection, even one managed from the Enterprise Admin Console, the add-in does not load a Claude account's connectors, so it reports zeros to your OpenTelemetry collector. Otherwise it takes a snapshot once that load finishes, covering servers from the deployment's configuration too. On the `agent.query` span, connected servers are tallied in `mcp.connected_count`, failed ones in `mcp.failed_count`, and both groups together in `mcp.configured_count`.